**Dates that shape what the Compliance API Activity Feed contains**

How far back a given kind of entry reaches in the Activity Feed depends on which rule produced it. Three starting points and one date-independent rule matter.

**November 13, 2026, about 17:00 UTC.** Activities that belong to a member's account carry a `null` `organization_id`, and the feed records them only for members whose email address is on a domain verified by the parent organization. Up to this moment it could also record them for members on other domains. Nothing from that period was removed. Where the member's domain is unverified, some details are returned as placeholders: the `ip_address` reads `0.0.0.0`, the `user_agent` reads `UNKNOWN`, and `claude_user_settings_updated` shows `null` for every `previous_value` and `current_value`. Most of these details return once the domain is verified.

**December 2026.** Certain activities recorded for the parent organization, such as sign-ins, are also copied to the linked organizations they concern. Anything older than this month has no copies, and the feed does not create them after the fact.

**The day a domain is verified.** Account-level recording for that domain's members starts then, with no backfill. Verification happens in the **Verify your domain(s)** step of SSO setup, one subdomain at a time: `eu.example.com` has its own start date even if `example.com` was verified long before. Members on a domain that can't be verified, `gmail.com` for instance, have no start date.

**No date at all: consent.** Whether `user_consent_recorded` or `user_consent_revoked` is returned depends only on having an `organization_id`. An old entry with one is returned, and a new entry without one is not.